**Quick one: does an MCP `headersHelper` in Claude Code inherit my credential env vars, and what directory does it run in?**

The answer depends on where the helper is defined. Claude Code 2.1.238 (August 20, 2026) changed an MCP `headersHelper` that comes from a project `.mcp.json`, a plugin, or an agent file to run without inherited credential environment variables. A helper from one of those three places can't count on credentials passed down through the environment.

For the directory, the same release made helpers at user, managed, and claude.ai scope run from the Claude config directory. Keep that in mind if a helper at one of those scopes uses relative paths.